`index.describe_index_stats()` displays the statistics of a Pinecone index. The February 2024 Claude Cookbook Python notebook "Retrieval-augmented generation using Pinecone" calls it right after connecting to the newly created index through the Pinecone client `pc`. At that point `total_vector_count` should read 0, since no vectors have been added yet:

```python
index = pc.Index(index_name)
time.sleep(1)
# view index stats
index.describe_index_stats()
```